**Q: My manager wants a rule for when we're justified in picking Claude Fable 5.2 over Claude Opus. What's a sensible test?**

A: Let your evals decide, in a set order. Begin with the latest Claude Opus model, which is the starting point for most workloads. If the results miss your requirements, raise the effort on that Claude Opus model and run the evals again. Move to Claude Fable 5.2 (`claude-fable-5-2` on the Claude API) when the scores at higher effort still fall short. Claude Fable 5.2 is built for demanding reasoning and long-horizon agentic work. A test at default settings alone doesn't meet this bar, since the trigger is a Claude Opus model missing your requirements at higher effort.